A platform engineer, Kwame, faces a migration that touches applications on three operating systems, and a long backlog of tickets sits behind it. His team is too small to work through everything one item at a time.

Grok Build, an AI coding platform on Claude Marketplace, offers cloud agents for large projects. According to its listing, these agents scale to the size of the work, and they plan and clear a backlog in parallel, which is how the listing says large projects ship in less time. The agents have VMs (virtual machines) for Mac, Windows and Linux. On that basis the listing claims they can work on any app or take on any migration. Kwame's three targets are Mac, Windows and Linux, so each has a matching VM type in that description.